Nothing moved. The author of a crossword-construction helper on Claude Haiku 5.5 stopped his code from rewriting the opening message, replayed his sample conversations, and saw identical breaks and an identical count of lost reasoning. His cursor is on the revert button.

He should leave the fix in place for now. Under preserved thinking, the Claude API invalidates `thinking` blocks after any edit to content already sent. His first-break pair, the two requests where a conversation first broke, still contains another edit, and the drop count cannot move while any edit on that pair remains. The replay probe will therefore repeat the same breaks after a single correct fix.

The evidence to read is the pair diff from `prefix_diff.py`. If `messages[0] (user) content[0] (text) changed` is gone from its output, the fix worked, and reverting it would be a mistake.